**Is `ant` interactive-only, or can I automate it? Claude Code too?**

Both are supported. The `ant` CLI for the Claude API works in scripts and automation, and it can be used from Claude Code.

One example is `ant apply` (CLI version 1.30.0 or later), which syncs resources such as agents and environments from files in your repository. In an interactive terminal it prints a plan and waits for approval. Without a terminal it prints the plan and stops, so a script has to pass a flag:

```bash
ant apply --yes .      # apply without asking for confirmation
ant apply --dry-run .  # print the plan only
```

Note that `--dry-run` exits 0 even when the plan is blocked, so its exit code won't tell a script that the plan is blocked.